**What comes back from `resources/templates/list`? Just an array?**

More than an array. In the Model Context Protocol (MCP) specification version 2026-07-28, the example result for listing resource templates (parameterized resource URIs) holds five fields: `resultType` set to `"complete"`, the `resourceTemplates` array, `nextCursor` for requesting the next page, and two caching fields, `ttlMs` and `cacheScope`. Here is a shortened form of that example, with optional template fields removed:

```json
{
  "jsonrpc": "2.0",
  "id": 3,
  "result": {
    "resultType": "complete",
    "resourceTemplates": [
      {
        "uriTemplate": "file:///{path}",
        "name": "Project Files"
      }
    ],
    "nextCursor": "next-page-cursor",
    "ttlMs": 300000,
    "cacheScope": "public"
  }
}
```

The values `300000` and `"public"` are the ones this example happens to use for `ttlMs` and `cacheScope`.